Some projects can stay unnamed even after a correct lookup, so a script that adds names to a Claude Enterprise cost report has to allow for gaps. The matching itself has three steps. Take `claude_project_id` from each row of the Usage and Cost Analytics API report grouped by project (beta). Find the same value as `project_id` in the response from Get Chat Project Usage or Get Project Usage in the Claude Enterprise Analytics API. Then read `project_name` from that entry.